**The `webhook-signature` header in Inference hooks**

`webhook-signature` carries the signatures on a request that Anthropic sends to an AI security server, the HTTPS verdict service for Inference hooks (available only to Claude Enterprise organizations). It holds one or more space-separated `v1,<base64>` values. Each is an HMAC-SHA256 over `{webhook-id}.{webhook-timestamp}.{raw body bytes}`, where the first two parts are the values of those headers. Accept the request if any value matches your own under a constant-time comparison. In Python, `expected` is your computed `v1,<base64>` bytes and `signatures` is the header value:

```python
any(
    hmac.compare_digest(expected, candidate.encode())
    for candidate in signatures.split()
)
```